Tom is setting up his father's iPhone. His father likes speaking to Claude but keeps losing track of the app, so Tom wants obvious buttons sitting right where the phone's icons are.

The Claude widget from Claude for iOS fits, since it places buttons for a new chat, dictation mode and taking a photo on the Home Screen. On iOS 18 and above, Tom adds it this way:

1. From the Home Screen, touch and hold a widget or an empty area until the apps jiggle.
2. Tap Edit in the upper-left corner.
3. Tap Add Widget.
4. Search for and select Claude.
5. Tap Add Widget.
6. Tap Done.

His father can then tap the microphone button to open the app in dictation mode. Interactions started through the widget count toward the usage limit.